**Our Google Cloud account calls the new model by exactly the same ID as the Claude API does. Since there's nothing to translate, I can skip the override on our self-hosted Claude Managed Agents server, right?**

You still need the entry. When `inference.provider` is `vertex` (Claude Models on Google Cloud, Google managed), a model that's newer than your server's release has to be added to the `model_id_overrides` setting. If your account uses the Claude API ID for that model, map the ID to itself, so that the same string appears on both sides of the mapping.

The rule is identical for `foundry` (Microsoft Foundry). Restart your servers once you've changed the setting.